The Dext connector for Claude follows each user's existing Dext permissions. A person who asks Claude about practice data through the connector sees only the practices and clients that are already visible to them in the Dext app. Dext is a bookkeeping automation platform, and the connector is its read-only integration for accounting and bookkeeping firms.